An admin may want Claude Tag to stay out of some Slack channels based on their names, and to join certain new public channels without anyone adding it. Blocked channel patterns handle the first need, and auto-join channel patterns handle the second. Together these two lists make up the channel name rules. They are set on the Advanced tab, either on the Slack page, which is the organization-wide root, or on the page of an individual workspace.